A C# program talks to a running Claude Managed Agents (beta) session by posting events to it, whether the content is a prompt, an approval or a tool's output. One call covers these cases. It takes the session ID and an object whose `Events` list holds `BetaManagedAgentsEventParams` values: `Send` on `client.Beta.Sessions.Events`. Import `Anthropic.Models.Beta.Sessions.Events` to get the event classes. Here the event denies a paused tool call.

```csharp
using Anthropic.Models.Beta.Sessions.Events;

BetaManagedAgentsEventParams e =
    new BetaManagedAgentsUserToolConfirmationEventParams { ToolUseID = call.ID, Result = "deny" };
await client.Beta.Sessions.Events.Send(session.ID, new() { Events = [e] });
```